**Q: I'm estimating costs for prompt caching on the Claude API. I've been assuming cached tokens cost 10% on every model and that writing them is free. Are those numbers safe?**

Neither assumption holds. Writing to the cache costs 25% more than normal input. The price of reading from the cache depends on the model, so no single figure covers them all:

- Most models: 10% of the normal price
- Claude Opus 5.5 and Claude Sonnet 5.5: 5%
- Claude Fable 5.2 and Claude Fable 5.1: 2.5%

For your estimate, apply the 25% surcharge to the tokens reported in `cache_creation_input_tokens`, and apply your model's read rate to the tokens in `cache_read_input_tokens`. Both fields appear in the response's `usage`.